`CLAUDE_CODE_PROCESS_WRAPPER` is the Claude Code environment variable that routes the processes Claude Code starts from its own binary through a corporate launcher. Its value is the launcher's absolute path, such as `/opt/corp/launcher`. Once it is set, Claude Code runs the launcher and passes the Claude Code command as the launcher's arguments. The feature serves organizations whose policy says every process on a workstation must start through a mandatory launcher that applies a sandbox, network controls, or credential injection. The variable requires Claude Code v2.1.208 or later and is ignored on Windows.